Preserved thinking's opt-in controls are listed platform by platform, so their availability has to be confirmed for the platform an integration actually uses. Preserved thinking is the Claude API behavior, found on models such as Claude Mythos 5.2 and Claude Haiku 5.5, in which a replayed `thinking` block must match the conversation that produced it. A preserved-thinking migration report records platform and model among its opening assumptions.